A climbing gym's class-booking assistant uses Claude Sonnet 5.5 with reasoning turned off through `thinking: {type: "between_tools"}`. A premium tier that raises the work level crashes with this 400: `output_config.effort 'xhigh' is not supported when thinking is disabled on this model. Use effort 'high' or below, or enable thinking.`

The `between_tools` setting on Claude Sonnet 5.5 has three restrictions. Effort `xhigh` or `max` is rejected. Placing `display`, `budget_tokens` or `block_binding` beside it is a 400. A per-message effort change also fails, with `messages.N: output_config.effort 'low' differs from the 'high' in effect before it; ...`.

A valid request holds `thinking` to the type alone and keeps one effort throughout the conversation:

```json
{
  "thinking": {"type": "between_tools"},
  "output_config": {"effort": "high"}
}
```

For `xhigh` or `max`, the premium tier has to run with thinking enabled.